**Q: How do I delete a session through the Compliance API's session endpoints, or restore one?**

I'm building an admin tool for our Claude Enterprise org and assumed that both actions existed.

**A:** Neither is available there. The session endpoints are read-only, in both families: local sessions, which run on users' machines, and remote sessions, such as Cowork in the cloud. You can list sessions and retrieve transcripts, but you can't delete a session through those endpoints.

Sessions do get deleted by other routes, for example when a user deletes the scheduled task whose runs started them. After deletion, the remote session endpoints stop returning the session, the messages endpoint responds with 404 Not Found, and the transcript isn't recoverable through the Compliance API. Export any transcript you must keep while the session exists.